# Comparing the Four Certificate Operations in Anthropic's Tunnels API

The Certificates resource of Anthropic's Tunnels API offers four operations: create, get, list and archive. They differ in HTTP method and in path, where `{tunnel_id}` identifies a tunnel and `{certificate_id}` identifies one of its certificates.

| Operation | Method | Path |
|---|---|---|
| Create Tunnel Certificate | `POST` | `/v1/tunnels/{tunnel_id}/certificates` |
| List Tunnel Certificates | `GET` | `/v1/tunnels/{tunnel_id}/certificates` |
| Get Tunnel Certificate | `GET` | `/v1/tunnels/{tunnel_id}/certificates/{certificate_id}` |
| Archive Tunnel Certificate | `POST` | `/v1/tunnels/{tunnel_id}/certificates/{certificate_id}/archive` |

**Same path, different method.** Creating and listing share one path. A `POST` to `/v1/tunnels/{tunnel_id}/certificates` creates a certificate, while a `GET` to that address lists the tunnel's certificates.

**Same method, different path.** Both read operations use `GET`. The presence of `{certificate_id}` at the end is what turns a listing into the retrieval of a single certificate. Likewise, creating and archiving both use `POST`, but archiving targets a particular certificate and ends in `/archive`.

**Identifiers needed.** Every operation takes a `{tunnel_id}`. Get Tunnel Certificate and Archive Tunnel Certificate also take a `{certificate_id}`, whereas Create Tunnel Certificate and List Tunnel Certificates do not.

**Terms in common.** The whole Tunnels API is in research preview, so all four calls require the `anthropic-beta: mcp-tunnels-2026-06-22` header, and the API may change without a deprecation period.